# Design note: shipping a Rust MCP server without a toolchain requirement

**Context.** Our Model Context Protocol (MCP) server is written in Rust, and most of its users do not have Rust installed. We want it listed in the MCP Registry, which is in preview and may have breaking changes or data resets before general availability.

**Options.** Rust authors get two first-class distribution paths, selected in `server.json`: `registryType: cargo` and `registryType: mcpb`. The registry supports either and does not prescribe one. Cargo support is there for authors who want to distribute source and would otherwise have been forced into the MCPB binary-packaging workaround. That is not our situation.

**Decision.** We use MCPB. It delivers a prebuilt binary through GitHub or GitLab Releases, and end users install no toolchain. It is the right path when "no Rust toolchain required" is the priority, as it is for us.

**Consequences.**

1. The artifact has to be hosted on a GitHub or GitLab release, the two locations that the registry currently supports for MCPB.
2. Our entry uses `"registryType": "mcpb"`, and `identifier` holds the artifact's download URL, in the style of `https://github.com/username/image-processor-mcp/releases/download/v1.0.0/image-processor.mcpb`.
3. The package metadata must include `fileSha256`, the SHA-256 hash of the artifact. We compute it with `openssl`, substituting our own file name in this command:

```bash
openssl dgst -sha256 image-processor.mcpb
```